**How a deployment's budget is applied**

A deployment budget in Claude Managed Agents (beta) has the same shape as the budget on a single session:

```json
{"type": "limit", "max_list_cost": {"amount": "500", "currency": "USD"}}
```

The `amount` is in US cents, so this example is $5. The deployment applies the budget to each session it starts, where it acts as that session's hard spend ceiling, measured at public list rates.